**Code review: a retry loop that cannot outlast a spend stop on Claude Platform on AWS**

This Python helper wraps calls to Claude Platform on AWS, the Anthropic-operated Claude platform that you reach through an AWS account. `send` is the team's own function and returns an HTTP status code.

```python
import time

def call_with_retry(send):
    while True:
        status = send()
        if status != 429:
            return status
        time.sleep(60)
```

**Comment 1: the loop may spin for days.** The Start, Build, and Scale usage tiers each have a monthly spend cap. Once the organization's usage for the calendar month hits it, requests return HTTP 429, and no retry of that error succeeds before 00:00 UTC on the first day of the next month, unless the organization reaches a higher tier first. Bound the attempts and alert a person who can request that tier.

**Comment 2: HTTP 400 is passed up unexplained.** A spend limit that an admin set for the organization or a workspace produces 400, not 429. It clears at the same monthly boundary, or earlier if someone raises or removes the limit. Mention this cause in the alert.

**Comment 3: the first failure does not mark the final cost.** Spend is computed at list prices and may trail real usage by about 2 hours. Traffic can therefore pass the cap or limit before errors begin, and the excess is charged.

**Comment 4: name the inbox to check.** A tier cap notice goes to the organization's **Email recipients** and the AWS Marketplace sign-up address. An organization limit notice reaches only the organization's **Email recipients**. A workspace limit notice goes to the workspace's recipients (the organization's, if it has none) and to the sign-up address.